Anthropic's xlsx skill, part of the anthropics/skills repository, requires Claude to put formulas in cells and never hardcoded results. Its example writes a sum as a live formula with openpyxl:

```python
sheet['B10'] = '=SUM(B2:B9)'
```

Adding up B2 through B9 in Python and writing that total into B10 is the approach the skill rules out. The stated reason is that the sheet must recalculate when its inputs change.